# Design note: a progress panel fed by the Python Agent SDK

**Context.** Our service runs project work through the Python Claude Agent SDK and needs to show users how far along Claude is.

**Data feed.** In a session with the task-tracking tools, Claude maintains a written todo list and updates item statuses as it goes. Each change is a structured tool call in the message stream, and the panel renders from those calls.

**Opting in.** Models newer than Claude Opus 4.7, Claude Sonnet 4.6 and Claude Haiku 4.5 track multi-step work without a written list. The opt-in exists for applications that read the tool calls, so we apply it to sessions that feed the panel and leave it off elsewhere.

```python
options = ClaudeAgentOptions(
    max_turns=15,
    permission_mode="acceptEdits",
    env={"CLAUDE_CODE_ENABLE_TODO_TOOLS": "1"},
)
```

The prompts ask Claude to do real work on a project, and `permission_mode="acceptEdits"` auto-approves the resulting file edits.

**Binary choice.** The SDK applies its tool defaults through the bundled Claude Code binary. On a model that lacks the tools by default, a session that isn't opted in emits no `tool_use` blocks for them. Setting `cli_path` (`pathToClaudeCodeExecutable` in TypeScript) to a separate install would give us that install's tools under its own defaults, so we leave it unset.

**Parsing.** The panel can't assume canonical key names. Before execution, Claude Code repairs some near-miss keys, turning `id` or `task_id` into `taskId` and `active_form` into `activeForm`. The stream shows the unrepaired input, so for a `TaskUpdate` block we try all three spellings of the ID:

```python
task_id = (
    block.input.get("taskId")
    or block.input.get("id")
    or block.input.get("task_id")
)
```